The Unclear bucket in the speed-to-lead skill of Anthropic's Small Business plugin holds inquiries that lack enough information to sort. For these, the skill tells Claude to reply with the single question that resolves the matter, meaning the one whose answer changes the outcome. It rules out longer replies with the words "Not a form, not four questions." The resolving questions it names as most common are what service, where, and when.